**85.00% versus 78.00% in an end-to-end RAG comparison**

Seven percentage points separated the two models compared with Promptfoo, the open source LLM evaluation toolkit, in the Claude Cookbook's July 2024 Retrieval Augmented Generation (RAG) guide. The lower average of 78.00% belonged to the provider "Haiku: T-0.0", which was Claude 3 Haiku. The higher average of 85.00% went to "3.5 Sonnet: T-0.0", which was Claude 3.5 Sonnet. Both scores describe that single recorded end-to-end run and those two model versions.